Typing out a long metadata server URL keeps tripping up the maintainer of a bus-timetable announcement tool on Compute Engine. The gcloud CLI is installed on the instance, and he would prefer a command to get the Google identity token.

gcloud offers one. For Workload Identity Federation, where the Google-signed token of the attached service account is exchanged for a short-lived Claude API access token, this command is an alternative to the raw HTTP request:

```bash
gcloud auth print-identity-token \
  --audiences="https://api.anthropic.com" \
  --include-email
```

The value given to `--audiences` is the audience registered on the Anthropic side, and the flag is spelled in the plural. `--include-email` is there because the federation rule, which matches token claims to an Anthropic service account, should check the `email` claim along with `sub`. The printed token then goes to `POST /v1/oauth/token`.